**A colleague told me that a research-style agent like Field monitor must be configured for high effort. Is that what the template actually ships with?**

Your colleague is mistaken about this template. The Field monitor quickstart for Claude Managed Agents, which scans software blogs and writes a weekly brief, sets effort to `low`. You can confirm it in the YAML frontmatter of its `agent.md`:

```yaml
model:
  id: claude-opus-5-6
  effort: low
```

Notice the shape as well as the value. Here `model` is an object with two fields: `id` selects the model, `claude-opus-5-6`, and `effort` sits beside it, nested under `model`. When you copy the template, keep both lines indented under `model:` so the structure matches.